**`/status` and expired logins in Claude Code**

The `/status` command in Claude Code can reveal that a stored claude.ai login has expired before any model request fails because of it. In that state, its output includes a `Login` row with this value:

```text
Expired — log in again
```

On seeing that row, run `/login` to sign in again before sending more requests.